A support-automation team has the ID of an agent session that someone deleted without archiving, and its storage is still allocated. They want it removed without wiping a live session by mistake.

Self-hosted Claude Managed Agents on Kubernetes allows freeing the `/workspace` volume by hand, with a confirmation first. With the server's port forwarded and `ANTHROPIC_API_KEY` holding the server API key, they use the `ant` CLI:

```bash
ant --base-url http://127.0.0.1:8400 beta:sessions retrieve --session-id <session-id>
```

They continue only on `404 Not Found` with `Session not found`. If a session prints, it isn't deleted and they stop. Once confirmed, they delete the Kubernetes object that owns the volume:

```bash
kubectl -n cma delete sandboxes -l anthropic.com/session-id=<session-id>
```

That form is for GKE; other clusters use `sandboxclaims` instead of `sandboxes`. The files go with the object unless the storage class's reclaim policy is `Retain`.